Compaction at a token threshold, which summarizes a Messages API conversation once its prompt reaches a trigger, cut session costs on Claude Haiku 5.5 in Anthropic's October 21, 2026 test. Each session had 45 requests, a 5,000-token system prompt, 10,000-token user turns, and the 5-minute cache. At list prices:

| Trigger | Cost per session |
| --- | --- |
| No compaction | $0.729 USD |
| 150,000 tokens (default) | $0.272 USD |
| 90,000 tokens | $0.082 USD |
| 50,000 tokens | $0.075 USD |